An orchestra's owner account let a rehearsal-planning plugin through in claude.ai despite a failed content scan. The developer now needs to know whether her script can promote that version, and what happens if the owner changes their mind.

In the Plugins API for Claude Enterprise, an allowed failure can be reported as `completed` with `warn`. For as long as it is, the `warn` rules hold: members can be served the version, and her script can make it the served version through `served_version_id`. Once the version stops being allowed, the API reports the verdict of its newest completed scan. If the served version then reads `fail` or `unknown`, the plugin is withheld from members, and no earlier version is served in its place. Allowing a version that already reads `warn` leaves `content_scan` unchanged.